Tomás runs a two-person software shop and is often away from his desk. He doesn't want to approve a code change in the morning and then find work stalled in the afternoon because the test runs for that change needed a separate sign-off on cost.

In the single agent loop kit (GitHub repository anthropics/single-agent-loop-kit), the recommendation in the post-baseline check-in includes a token estimate for each eval run the first change needs. One answer from Tomás then covers both the change and those runs. After the baseline, the kit estimates every run from the baseline itself, which covers every task and is far closer than the small probe run made earlier:

```bash
estimate.py <flow dir> baseline --reps <r>
```

Tomás reads the proposed change alongside its run estimates and replies once.